While reviewing a teammate's prototype, a data engineer notices that every searchable vector is saved with a full copy of its paragraph. Her previous project saved only a reference number, and she wonders whether the prototype is wrong.

Both designs exist in retrieval-augmented generation (RAG) systems. Some implementations store just an ID with each embedding (the numerical vector representing a text's meaning), and that ID points back to the original text. The Python RAG example in the Claude Academy course "Claude with Google Cloud's Vertex AI" takes the other route for simplicity and stores the content directly with each vector in its custom `VectorIndex` class:

```python
store.add_vector(embedding, {"content": chunk})
```

What matters in either design is that the readable text can be recovered after a search, since the numbers alone mean nothing to a person. Her teammate's prototype matches the course's simpler approach.